**Q: rust sdk, org cost analytics. which call?**

In the Anthropic Rust SDK (anthropic-sdk-rust), use `client.beta().organization().analytics().cost().list(...)`. It lives in the beta namespace, so the chain starts with `client.beta()`. The method takes a `CostListParams` value and sends `GET /v1/organizations/analytics/cost`. Awaiting the call returns `Page<BetaAnalyticsCostItem>`, a page whose items are `BetaAnalyticsCostItem` values.

```rust
// params: CostListParams
// awaiting returns Page<BetaAnalyticsCostItem>
client.beta().organization().analytics().cost().list(params).await
```

`list` is the only method on `cost()`. Keep it apart from the neighboring `cost_report()` resource, which calls `GET /v1/organizations/analytics/cost_report` and returns `Page<BetaAnalyticsCostReportTimeBucket>` instead.